**Skills over MCP**

Skills over MCP is the feature that lets a Model Context Protocol (MCP) server give skills to Claude. A skill is a folder of files built around a `SKILL.md` file. The feature is built on the MCP Skills extension, and its setup work falls to the developer of the MCP server. A server names the extension by its identifier in its capabilities:

```json
"extensions": { "io.modelcontextprotocol/skills": {} }
```